# Handover memo: the per-turn check in our Claude agent loop

You are inheriting a TypeScript service that calls `claude-opus-5-6` through the beta tool runner in `@anthropic-ai/sdk`. Here is the part that looks removable and should stay.

We create the runner with `client.beta.messages.toolRunner({ model, max_tokens, tools, messages, stream: true })`. Because of `stream: true`, every pass of the outer loop gives us a message stream for a single turn. We read its events for display, then resolve it to a complete message so that we can see why the turn ended.

```typescript
class TruncatedToolInput extends Error {}

for await (const messageStream of runner) {
  for await (const event of messageStream) { /* display */ }
  const message = await messageStream.finalMessage();
  const hasToolUse = message.content.some((b) => b.type === "tool_use");
  if (message.stop_reason === "refusal") break;
  if (hasToolUse && message.stop_reason === "end_turn") break;
  if (hasToolUse && message.stop_reason !== "tool_use" && message.stop_reason !== "pause_turn") {
    throw new TruncatedToolInput(`tool input cut off by ${message.stop_reason}`);
  }
  if ((message.stop_reason as string) === "schema_enforcement_failed") {
    throw new TruncatedToolInput("output never matched the schema");
  }
}
```

The SDK version matters here. Releases older than 0.121.0 execute a turn's tools even after `refusal`, `schema_enforcement_failed`, or `max_tokens` with a `tool_use`, and looking at `stop_reason` on every turn is what guards against that. Starting with 0.121.0, the runner resumes `pause_turn` without help from us.

The two `break` lines end the conversation with no tool executed. A refusal may leave a half-written tool input, and an `end_turn` message can still contain the refused model's call after a fallback.

You will not find a line that names `max_tokens`. With a tool call it falls into the first `throw`, which our error handler never retries. Without one, the loop ends normally and the runner returns the shortened answer as the final message.